`prefix_binding_mismatch` and `model_binding_mismatch` point to different causes after a Claude API conversation switches models under preserved thinking. The first marks a prefix break: the harness changed the conversation that precedes a replayed thinking block, which is a bug to fix in the harness. The second appears on the older model's turns and says only that this model cannot read the earlier thinking blocks. That case is reported as "reasoning lost by routing", with the number of conversations and turns affected listed next to the prefix breaks, and the product owner decides what to do about it.